`qodo-get-rules` is one of the two skills included in Qodo Standards, a plugin in the Claude marketplace. The skill retrieves Qodo coding rules and applies them, choosing those relevant to implementation, planning, refactoring or code review. According to its description, it should be used on phrases such as "get rules", "load qodo rules" or "relevant standards".